Input for DESeq2 or edgeR comes from raw counts, which are stored in `salmon.merged.gene_counts.tsv`. Normalized expression, given as TPM values, is kept in a separate table called `salmon.merged.gene_tpm.tsv`. The nextflow-development skill in Anthropic's Bio-Research plugin singles out this pair, found under `star_salmon/`, as the key outputs of the nf-core/rnaseq pipeline at version 3.22.2.